**Go SDK: how do I look up which Anthropic organization my admin credential belongs to?**

Use the organization info call, which in Go is named `Get`:

```go
client.Beta.Organization.Get(ctx)
```

It belongs to the Admin API, Anthropic's API for managing an organization, and it corresponds to the REST endpoint `GET /v1/organizations/me`. The method sits directly on `Organization`, with no sub-resource such as `Users` in between, and it takes your context as its argument.

Watch the name if you're translating examples from elsewhere. The Python SDK spells the same operation `client.beta.organization.retrieve()`, and the `ant` CLI uses `retrieve` under `ant beta:organization`. The Admin API is available in SDK releases from August 26, 2026 on.